An internet provider writes outage notices with Claude from two services, one in Go and one in Java. Each pod runs an extra spiffe-helper container whose only job is writing a SPIRE identity token (a JWT-SVID) to a file, and the operations lead wants those containers gone.

For the Go service, Workload Identity Federation allows it. The Anthropic SDK accepts a token provider that fetches the JWT-SVID from the SPIFFE Workload API, which makes spiffe-helper unnecessary. The condition is a SPIFFE Workload API client library in the application's language. Mature ones exist for Go (go-spiffe) and Python (py-spiffe).

The Java service is the exception. Anthropic's Java SDK takes no token provider, so it has to read the JWT-SVID from a file, with `ANTHROPIC_IDENTITY_TOKEN_FILE` set to that file's path. Its spiffe-helper container keeps that file fresh.